Lucía prepares fresh hosts for Claude Code cloud sessions at a web agency. She has started writing a shell script that sets up a git identity and commit hooks on each machine before the runner launches.

The Claude Code self-hosted runner (public beta on Team and Enterprise plans) can do this preparation itself with `--configure-git`. The option is off by default, so Lucía passes the flag or sets the variable:

```bash
export SELF_HOSTED_RUNNER_CONFIGURE_GIT=1
```

With it on, the runner does four things at startup. It writes a global git identity, enables Anthropic commit signing, turns on git push negotiation, and installs commit hooks that add a `Co-authored-by:` trailer to commits. Lucía should check her installed version, because the push negotiation part requires Claude Code v2.1.257 or later.